How does a service know which Linear conversation to answer when Anthropic's idle webhook gives it nothing but a session ID, and it keeps no routing records of its own? The Linear × Claude Managed Agents quickstart in anthropics/claude-quickstarts has its bridge write the destination onto the session when creating it, then retrieve the session and read the destination back once the webhook fires. The two keys are `linear_session_id` and `linear_org_id`, and they live in the session's `metadata`, which keeps the bridge stateless.